# Retrospective: five mistakes in a first EFS bucket deployment

This illustrative retrospective describes a team setting up an Amazon S3 bucket for Enterprise Frontier Safeguards (EFS) with Anthropic's CloudFormation template, which builds the bucket, its KMS key and seven IAM roles for Anthropic to assume.

**Wrong file.** An engineer began with the template shown in Anthropic's documentation. That copy exists for reading and has `o-xxxxxxxxxx` standing in for Anthropic's AWS organization ID. The deployable file comes from the Claude Console.

**Wrong stack name.** The team's naming convention produced `efs-prod`, and the deploy ended in an `Fn::Select` error. That error signals a name other than `anthropic-storage-<RoleDigest value>` and changes nothing. The correct command has this shape, with the file unmodified:

```bash
aws cloudformation deploy --stack-name anthropic-storage-<RoleDigest value> \
  --region us-east-1 --template-file <this file> \
  --capabilities CAPABILITY_NAMED_IAM \
  --parameter-overrides OrganizationId=... BucketName=... RoleDigest=...
```

**Wrong organization.** The AWS Organizations id went into `OrganizationId`, which expects the Anthropic organization id. The roles demand an external id made from that value on each assume-role call, so Anthropic could not use them. `RoleDigest`, a 20-character value that belongs to one organization id, user profile ID and bucket name, had been computed from the same wrong id. Because "Test setup" had not yet passed, the fix was to delete the stack and its unused bucket and deploy again.

**Wrong region.** The Console showed a region other than `us-east-1`, but the command had not been adjusted. A bucket anywhere except the region entered in the Console fails "Test setup".

**Wrong role name.** A pipeline role called `anthropic-efs-deployer` needed the bucket. The bucket policy refuses roles whose names start with `anthropic-efs-`, apart from same-account roles with no path that start with `anthropic-efs-<RoleDigest value>-`. The team replaced it with a role that had the string in neither name nor path.